A landscape architecture studio has three people: Dev, who owns it, and two designers. Dev keeps the books himself and dislikes paying for things nobody uses. He wants all three of them on a business subscription for Claude, but he remembers that this once meant buying two extra places that would sit empty.

Anthropic lowered the minimum for new Claude Team plans from five seats to two, a change it announced on July 16, 2026. Its stated reason fits Dev's case: a small team can get a business plan and sign up without paying for five seats. With the floor at two, his studio of three is above the minimum and no longer has to order five. He gets the new minimum by buying the Team plan on claude.ai, provided the studio is in a location where the Team plan is available.